Two architects at a retail chain disagree. Hana wants one AI agent directing the rest, while Devon wants agents that coordinate among themselves, and each assumes the company must pick a single approach for everything.

Anthropic's guide "Building Effective AI Agents" frames the core distinction among multi-agent patterns as a matter of coordination philosophy, with three positions: centralized control, where a supervisor delegates; distributed autonomy, where peer agents coordinate directly; and structured orchestration, where a workflow sets the sequence and conditions of tasks. The guide also says organizations frequently combine these patterns to build robust, scalable solutions that match their specific business requirements. Hana and Devon can therefore go through the retailer's needs one at a time and mix the three philosophies where each fits.